Priya, founder of a small software firm, worries that people skim past the first line of her hiring ad. The Job Post Structure Guide, a reference file in the job-post-builder skill of Anthropic's Small Business plugin, calls that first part the Opening Hook and sets it at 2–3 sentences. It should lead with the why: why the role exists, what problem it solves, or what moment the company is in. According to the guide, this is what makes a candidate stop scrolling.

The guide's bad example is "We are looking for an experienced marketing manager." Its good example is "We're doubling our go-to-market team this year and need someone to own how we show up in enterprise accounts — from first touch through renewal." Priya's opener should likewise explain the reason behind the hire instead of just naming a title.